**How granular should a task breakdown for a Claude support bot be? Example, please.**

Anthropic's car insurance example for Claude Platform uses four key tasks, each with a few subtasks:

1. **Greeting and general guidance:** welcome the customer warmly and give general information about the company and the interaction.
2. **Product information:** explain electric vehicle coverage, answer questions on unique electric vehicle insurance needs, handle follow-ups about the quote or insurance details, and offer source links when appropriate.
3. **Conversation management:** stay on car insurance and redirect off-topic questions to relevant subjects.
4. **Quote generation:** ask eligibility questions, adapt them to the customer's responses, submit the collected information to the quote generation API, and present the quote.